Whoever calls the Claude Models API by hand, without an SDK, supplies a credential and a version date with the request. Both travel as headers. The version date `2026-10-21` goes in `anthropic-version`, and the API key goes in `x-api-key`; an environment variable such as `$ANTHROPIC_API_KEY` is one way to provide the key. Fetching the record for Claude Opus 4.8 with `curl` looks like this:

```bash
curl https://api.anthropic.com/v1/models/claude-opus-4-8 \
  -H "anthropic-version: 2026-10-21" \
  -H "x-api-key: $ANTHROPIC_API_KEY"
```